# Configuration review: a Cowork monitoring setup meant for cloud sessions

An administrator on a Team or Enterprise plan proposes these values for Cowork's OpenTelemetry (OTel) monitoring in **Organization settings > Data and privacy**. The aim is to receive events from Cowork sessions that run in the cloud.

```
OTLP endpoint:       http://user:pass@otel_collector.example.com:4318
OTLP protocol:       http/protobuf
OTLP headers:        (empty)
Resource attributes: deployment.environment=prod,team=platform
Content capture:     (nothing selected)
```

**Endpoint.** The collector URL breaks three cloud requirements. It starts with `http://` where `https://` is needed, it embeds a username and password, and its hostname has an underscore, when only the letters a to z, digits, hyphens, and dots are allowed. Switching to an IP address would fail too, because a hostname is required, and it must resolve in public DNS to public IP addresses only. Further requirements exist beyond these.

**Port.** With `:4318` in the URL, cloud events can fail to arrive. The collector can keep its port if a load balancer or reverse proxy listening on 443 sits in front and the endpoint field holds that URL.

**Headers.** Cloud events originate on Anthropic's servers, which means the collector must be reachable from the public internet. It should require authentication through a send-only credential entered in this field.

**Remaining fields.** The protocol is valid, as `http/json` would also be. The resource attributes are attached to exported events. Content capture, which adds content such as **Tool inputs** to the metadata, is optional.

Corrected values:

```
OTLP endpoint: https://collector.example.com
OTLP headers:  Authorization=Bearer your-token
```